# Troubleshooting: the `Estimated cost` in Claude Code looks wrong

**Symptom.** The `Estimated cost` line that `/usage` prints under the **Session** heading differs from what you expected or from what you were billed.

**Start with what the figure is.** Claude Code calculates it locally from token counts. It is an estimate and never the authoritative billing record. The checks below cover specific reasons for a difference.

**Check 1: you are on a subscription plan.** On Pro, Max and Ultra, the figure isn't your bill, since the Session block shows API token usage and is intended for API users. Look at the plan usage bars, activity stats and usage breakdown that subscribers get on the same `/usage` screen.

**Check 2: your organization pays contracted rates.** By default the calculation uses list price. An administrator can put a `modelPricing` table in the organization's managed settings so that the contracted rates are used. You can tell whether this has been done by looking at the line itself: with a table in effect, it carries the note `at your organization's configured rates`. If the note is absent, the amount is based on list price.

**Check 3: the total is higher than list price suggests.** When a Claude API response is billed at the 1.1× data residency rate, Claude Code multiplies the list price of that response's tokens by 1.1 in the session cost. A response whose tokens come to $2.00 at list price therefore adds $2.20. The status line's cost field displays the same total, and the multiplied amount also counts toward `--max-budget-usd`.